# Code review: a permission rule list for Claude Code

A teammate proposed these Claude Code permission rules, along with strict sandbox mode (`sandbox.allowUnsandboxedCommands: false`). The team was moving from version 2.1.259 to 2.1.260.

```text
Read(./**/build/**)        # deny
Bash(ls) x
Edit(C:\dir\(name)\**)
```

**Line 1.** The author feared that this deny rule would block builds. On 2.1.259 it did, because that release applied `Read()` deny rules to Bash arguments. A `Read(./**/build/**)` rule denied `npm run build` in every mode, and `cd … && grep` prompted even in auto mode. Claude Code 2.1.260 (September 3, 2026) reverted that change, so the rule can stay.

**Line 2.** Remove the trailing `x`. A rule with text after the closing parenthesis never matched anything. Earlier versions ignored it silently, and 2.1.260 began reporting it as an invalid setting.

**Line 3.** Here `\(` is read as an escaped parenthesis, not as a path separator followed by a parenthesis. Version 2.1.260 improved the settings error for this kind of rule so that it suggests an unambiguous spelling. Use the spelling that the error offers.

**Strict sandbox mode.** The pull request claims that this setting confines every command, which is too broad. In 2.1.260, commands typed at the `!` bash-mode prompt were changed to run outside the sandbox even with `sandbox.allowUnsandboxedCommands: false`, like typing into your own terminal.

**Unattended runs.** The same rules will serve a headless host where nobody answers prompts. Claude Code 2.1.259 (September 2, 2026) added `--permission-prompts none` for that case. Anything that would prompt is denied automatically, while the active permission mode, including auto mode, keeps deciding.